A compliance coordinator has confirmed which law covers a consumer's request to stop the sale of her personal information, and he now has to put dates in the team calendar. The law is CCPA/CPRA, and the compliance-check skill in Anthropic's Legal Productivity Plugin gives two separate clocks for requests under it. The initial acknowledgment is due within 10 business days. The substantive response, which actually fulfills or answers the request, is due within 45 calendar days and can be extended by 45 days with notice. One period counts business days and the other calendar days, so he enters them separately. In the skill's timeline table, CCPA/CPRA is the only regulation with a stated acknowledgment deadline. The skill does not provide legal advice, and qualified legal professionals should review compliance assessments.